**Q: I set an allowlist in `urlPolicy` on the Anthropic TypeScript SDK browser toolset, but an allowed page redirected elsewhere and my function never ran. Is this a bug?**

No. In `browser_toolset_20260801`, `urlPolicy` sees only the address the model asks for. It never sees a redirect, a subresource or a navigation that a page starts, so your driver class must intercept requests itself. The toolset does not expose the policy, so keep your own reference and call it:

```ts
// in the driver's constructor
this.policy = options.urlPolicy;

// in your request handler
await this.policy?.({}, url);
```

Keep the `await`, because an async policy refuses nothing unless it is awaited. Abort the request on any exception. When you refuse a navigation that the page started, report it as a `{ type: 'navigation_refused' }` state change in the driver's `browserState` report.